**Q: To get the Bufo frog onto my claude-desktop-buddy device, I have to flash it over USB from the command line, correct?**

USB flashing works, but it is one of two options. The bufo character pack, the example frog character for the ESP32 desk pet in Anthropic's claude-desktop-buddy repository, can also be installed by dragging its folder, `characters/bufo`, onto the Hardware Buddy window.

For the USB route, the repository has a Python script that takes the pack's folder as its argument:

```bash
python3 tools/flash_character.py characters/bufo
```

Both methods install the same pack, which is made up of fifteen GIFs and the manifest that maps them to the pet's seven states.